Short key IDs computed by an insurance quoting company's verifier never match the ones in the signature lines. The developer reused code that derives the ID from a name plus the key.

That code follows the name-dependent key ID that the base signed-note format defines for Ed25519 keys. The Access Transparency transparency log (beta, Claude Platform Compliance API) uses a different rule, the one from the ECDSA note-verifier encoding. Its `key_hash` covers the key bytes alone: the first 4 bytes of SHA-256 over the DER `SubjectPublicKeyInfo`. These equal the first 4 bytes of the key's `fingerprint`, written as eight lowercase hex digits. The origin, the log's name string, plays no part, so `key_hash` does not change with it.

The developer drops the name from the computation. The value serves as a selector that pairs a key with a checkpoint's signature line, and it is not an identity.